**Q: Which meeting statuses should a Zoom Meeting SDK bot watch to notice a dropped connection?**

The example bot in the Zoom plugin's Meeting SDK Bot (Linux) guide monitors the connection in its `onMeetingStatusChanged(MeetingStatus status, int iResult)` callback and treats four statuses in three ways:

- `MEETING_STATUS_RECONNECTING`: the bot only logs that the connection was lost and the SDK is reconnecting.
- `MEETING_STATUS_FAILED` or `MEETING_STATUS_DISCONNECTING`: the bot calls its own `handleDisconnection(iResult)`, which runs the retry logic.
- `MEETING_STATUS_INMEETING`: if reconnection attempts were made, the bot logs success and resets the counter.

```cpp
case MEETING_STATUS_INMEETING:
    // Reconnection successful
    if (reconnectionAttempt > 0) {
        cout << "[BOT] Reconnected successfully!" << endl;
        reconnectionAttempt = 0;  // Reset counter
    }
    break;
```

Because of the reset to 0, a later disconnection starts counting afresh.